**Questions and answers: why cubic chose Claude Sonnet 4**

*Which model did cubic pick, and on what grounds?*
cubic, an AI-powered code review platform, chose Claude Sonnet 4. Anthropic's customer case study names two critical capabilities behind the choice: working with development tools, and well-calibrated confidence assessment.

*What does tool use look like in cubic?*
The model is equipped much as a human reviewer would be. Co-founder Paul Sanglé-Ferrière said that cubic gives Claude essentially an IDE (integrated development environment), just as a person would have when reviewing code on a laptop. He added: "It has a bunch of tools that allow it to navigate through the codebase and find problems." cubic's automated review relies on this ability.

*What is confidence calibration?*
Calibration is the match between how sure a model says it is and how often it turns out to be right. In explaining cubic's selection of Claude Sonnet 4, the case study said that when Claude reports being 80% confident about something, it is typically correct about 80% of the time. That match makes its confidence levels reliable indicators for teams.

*Why does calibration matter to cubic's customers?*
Engineering teams vary in what they want from a review. "Different teams have different tolerances for what they like or what they don't," said co-founder Allis Yao. For that reason she considers it really important to have a model that can say "I'm very confident in this but less confident in that."